**Collecting members' standing instructions without a survey**

Marta runs internal tooling at a furniture maker. She wants to know what standing instructions her colleagues have given Claude in their personal settings, and so far she has been asking people to paste their text into a shared spreadsheet. Half of them forget.

The Claude Compliance API has an endpoint for this job: `GET /v1/compliance/organizations/{org_uuid}/user_preferences` lists the personal preferences of an organization's current members. Marta fills in one path parameter, `org_uuid`, which is her organization's UUID. The list covers people who are members now.

The endpoint is in beta, and it answers only for Enterprise organizations. Her company is on Enterprise, so this request replaces the spreadsheet:

```bash
curl https://api.anthropic.com/v1/compliance/organizations/$ORG_UUID/user_preferences \
    -H 'anthropic-version: 2026-10-21' \
    -H "Authorization: Bearer $ANTHROPIC_COMPLIANCE_API_KEY"
```